Forty-five minutes is the time to set aside for the Claude Academy course that readies pK–12 teachers to run an AI fluency workshop for their peers. No completion badge comes at the end of it. Both details apply to the course titled AI Fluency for pK-12 Train the Trainer.